**I keep seeing Glean called a "context platform," and I'm honestly not sure what that means in practice. I assumed it was only meant for human employees looking things up. Is that right?**

No, it serves two audiences. According to Glean's listing in the Claude Marketplace, the platform gives both employees and AI agents the context they need to get work done. The listing names four things that Glean connects across systems: company knowledge, people, decisions and workflows. "Context" here refers to that connected material. Employees draw on it through Glean Assistant, which helps them find answers and make decisions. On the agent side, Glean Agents use it to complete multi-step tasks across connected apps.